Audience Strategies processes interviews for its "State of Electronic Music" report by uploading transcripts from otter.ai to dedicated Claude projects. A series of prompts then has Claude do four jobs. It generates high-level summaries of key takeaways, sorts insights by report section (economic impact, cultural significance, policy challenges), extracts quotes that capture unique perspectives, and identifies themes that emerge across multiple interviews.